Seeing the timeout duration next to the elapsed time for a Bash command became possible in Claude Code 2.1.23, a release of Anthropic's agentic coding tool. Users who want to customize the verbs used by the spinner gained a way to do so in the same release, through a new setting called `spinnerVerbs`.